**Grep term, please: what finds the Managed Agents types in an Anthropic SDK repo?**

Search for `BetaManagedAgents`. Claude Managed Agents types in the Anthropic Java, Go, C#, PHP and Rust SDKs use the `BetaManagedAgents*` name prefix. In Go, for example, it marks the event types, and in PHP it marks the params. The `Beta` at the front matches the status of the feature in these SDKs, where Managed Agents support is beta.

C# developers get the SDK as a NuGet package, and its code is in `anthropic-sdk-csharp` under `github.com/anthropics/`. If you're working in Python, TypeScript or Ruby, try `beta.agents` and `beta.sessions` as search terms, since those SDKs expose the namespaces `client.beta.agents` and `client.beta.sessions`.